**A finished tool call inside an unfinished turn**

Consider a response that stops at `max_tokens` with an `available` resumption token and a fully written tool call among its complete blocks. The turn is still in progress, so the next request is a resume. The application returns the call as part of the assistant's content, sets the token, and includes no result for the call. In the terms of Resumable Messages, the Claude API beta behind the `resumption-2026-10-08` header, a complete `tool_use` block is sent back without a `tool_result`.